**Shortest curl to pull chat project activity from the Claude analytics API?**

This is the minimal request to Get Chat Project Usage, the beta Claude API endpoint that lists activity per project:

```bash
curl https://api.anthropic.com/v1/organizations/analytics/apps/chat/projects \
    -H 'anthropic-version: 2026-10-21' \
    -H "Authorization: Bearer $ANTHROPIC_API_KEY"
```

It is a plain GET with two headers and no query string, since every query parameter on this endpoint is marked optional. Set `ANTHROPIC_API_KEY` in your shell first. The key must carry the `read:analytics` scope, and the endpoint is offered to organizations on a Claude Enterprise plan. Results come 100 per page by default; add `limit` with a value from 1 to 1000 to change the page size.